Besides its badges for graded deltas, the report of `tres-asset-balance-validation`, a TRES Finance plugin skill for Claude Code that compares wallet balances with DeBank, uses three further badges. Missing (grey, `#6b7280`) marks an asset in TRES but not found in DeBank. Untracked (blue, `#3b82f6`) marks an asset in DeBank but not tracked in TRES. Position (purple, `#a855f7`) marks a DeFi position token, with or without TRES data.